A streaming service runs a Claude Enterprise MCP tunnel in two Kubernetes clusters through Helm, with a certificate authority (CA) and key that it supplied. The engineer holds a new `ca.crt` and `ca.key` and is tempted to overwrite the existing Secret.

The replacement uses a Secret with a new name. In each cluster, from the directory holding the two files, she runs this with a name of her choosing:

```bash
kubectl -n mcp-tunnel create secret generic tunnel-ca-new \
  --from-file=ca.crt --from-file=ca.key
```

She records the old Secret's name from `certificates.caSecret`, then sets that value to the new name. The recorded name is needed later: going back means pointing `certificates.caSecret` at it again, and the final cleanup deletes that Secret. An install with a name other than `mcp-tunnel` uses its own name in the command.